While reviewing a teammate's Terraform change, a security analyst wants to know what a machine identity in the company's Anthropic organization is authorized to do, and he wonders where that authorization is kept. The documentation for the Anthropic Terraform provider's `anthropic_service_account` data source answers this in two sentences: "A service account is a pure identity: name + org. Authorization lives on whatever references it (federation rules)." A service account, the named non-human identity that he is looking at, therefore consists of a name plus an organization. According to that documentation, the authorization is held by the things that point at the account, which it identifies as federation rules. The analyst's next step is to examine the federation rules that reference the service account.